**Only changing my own tool handler. Skip the workflow?**

*A finished Claude Managed Agents (beta) run was slow. I plan to speed up my custom tool code and won't edit the agent at all.*

Read it anyway. When the goal is better quality, cost or speed for a run that already happened, the dynamic workflow that run used comes before any edit, whether the edit lands in the agent or in your client code. The workflow decides what each phase and thread waits for, so your handler may not be the cause. Look at the free material first (`workflow_run.created` and the threads' first inputs), then ask the agent to print the workflow, a paid turn. If you can't get it, go ahead and treat the change as an inference.